`sts:ExternalId` is a condition in the trust policies of the IAM roles that the Enterprise Frontier Safeguards (EFS) CloudFormation template creates for a customer-held Amazon S3 bucket on Claude Platform. A caller must present the matching value to assume a role. When a user profile ID is given, the value is `anthropic-efs:${OrganizationId}:${UserProfileId}`. Without one, it is `anthropic-efs:${OrganizationId}`. The template chooses between them with its `HasUserProfileId` condition:

```yaml
sts:ExternalId: {"Fn::If": [HasUserProfileId, {"Fn::Sub": "anthropic-efs:${OrganizationId}:${UserProfileId}"}, {"Fn::Sub": "anthropic-efs:${OrganizationId}"}]}
```